A Claude Team plan can be started in two ways, as Anthropic described in its July 16, 2026 changelog entry on the two-seat minimum. Someone who already has a Free, Pro, or Max account on their work email can go to claude.ai/upgrade from that account. The other route is to sign up at claude.ai/login with a work email and choose the Team plan.